**Seeing which workspace spent what**

Allocating Claude API expenses across teams or projects calls for costs separated by workspace, and the cost description shows what each amount was for. Anthropic's Usage & Cost Admin API returns both dimensions from one `cost_report` query when its request parameters include `"group_by[]": ["workspace_id", "description"]`. In this Python snippet, `params` already holds `starting_at` and `ending_at`, and `headers` carries the Admin API key:

```python
params["group_by[]"] = ["workspace_id", "description"]
response = requests.get(
    "https://api.anthropic.com/v1/organizations/cost_report",
    headers=headers,
    params=params,
    timeout=30,
)
```